An agency runs a shopping assistant for several online stores. Each store's requests go through its own account, but all conversations sit in one shared table, and a background worker resumes them with whichever account is handy.

On Claude Haiku 5.5, this design loses reasoning. The model's responses can include thinking blocks, which hold its reasoning, and those blocks work only in the account that produced them or in a linked account. If the worker replays a stored conversation through a different account, the Messages API drops the blocks and completes the request without them.

The fix is to replay each conversation through the account that produced it. In practice, the agency stores the originating account alongside every conversation in its table, and the worker reads that value before it chooses credentials for the next request.